**The Test users list during a live app's change review**

The **Test users** list names the people who can link while a Linked billing app is restricted. It comes back in the Claude Console when a change to a live app is sent to review, holding the same people as before, and **Who can link** reads **Test users only** again. You can add and remove people during this period. When Anthropic approves the change, the Console hides the list and any eligible customer can link. Linked billing is a Claude Platform OAuth beta feature.